On the Claude API, Claude Opus 4.6 is an exception to the usual advice about interleaving. The model (`claude-opus-4-6`) accepts extended thinking, the deprecated fixed budget set with `budget_tokens`, yet it ignores the `interleaved-thinking-2025-05-14` beta that enables thinking after tool results on certain other models. Sending the beta to Claude Opus 4.6 therefore doesn't add thinking between tool calls. Adaptive thinking, the `adaptive` value of `thinking.type`, is what to use with this model when thinking has to follow tool results.